Most of the console work in creating an AWS KMS key for Claude's customer-managed encryption keys (CMEK) is light. In the chosen region, the administrator opens **Customer managed keys**, clicks **Create key**, configures the key and gives it an alias, for instance `anthropic-cmek`. Key users and **Other AWS accounts** are both left blank, because the policy grants the needed access. That policy goes in just before **Review** and **Finish**: clicking **Edit** and overwriting the whole policy text happens at the step called **Edit key policy**.